An engineer on loan between two teams asks the gateway administrator whose AWS account her Claude Code requests will use. The company's Claude apps gateway lists three upstreams (inference destinations) in `gateway.yaml`, in this order: `bedrock-payments` with `groups: [payments-eng]`, `bedrock-search` with `groups: [search-eng]`, and `bedrock-shared` with no `groups` list.

The answer follows from her identity provider groups and the listed order. Requests start at the first upstream open to the developer and move to the next on failover:

- A `payments-eng` member tries `bedrock-payments`, then `bedrock-shared`.
- A `search-eng` member tries `bedrock-search`, then `bedrock-shared`.
- A member of both tries `bedrock-payments`, then `bedrock-search`, then `bedrock-shared`.
- Someone in neither group reaches only `bedrock-shared`.

Because she belongs to both groups, her requests begin in the payments account. Routing by `groups` requires Claude Code v2.1.314 or later on every gateway replica.